Say an MCP (Model Context Protocol) server runs at `https://my-mcp-server.example.com/sse` and a Claude Managed Agents agent (beta) should use it. In Python, pick a label for it, such as `my-tools`, and write two dicts. One declares the server by type, label and address, with no credentials, since those go in a vault. The other, placed among the agent's tools, refers to the server using the identical label. The first belongs in `mcp_servers`, and the second is an `mcp_toolset` entry:

```python
agent = client.beta.agents.create(
    name="MCP Agent",
    model="claude-opus-5-6",
    mcp_servers=[
        {"type": "url", "name": "my-tools", "url": "https://my-mcp-server.example.com/sse"},
    ],
    tools=[{"type": "mcp_toolset", "mcp_server_name": "my-tools"}],
)
```